A knitting-pattern assistant marks its stitch glossary to be kept for an hour and the current pattern, placed after it, for five minutes. For one request the glossary marker finds nothing stored while the pattern marker does, and the developer budgets for a fresh hour-long write.

No write is charged. With mixed lifetimes in Claude API prompt caching, billing uses three positions: `A` is the last cache hit, `B` the last 1-hour `cache_control` block after `A`, and `C` the last `cache_control` block. Here the final 5-minute breakpoint hits, so `A` sits there. No 1-hour block follows it, so `B` equals `A`, and `C` is that same block. Both write amounts, `(B - A)` and `(C - B)`, are zero, and the whole cached prefix is a cache read. Whenever `B` or `C` is larger than `A`, that position is necessarily a cache miss.